**Bringing Claude Code and Cowork spend under a cost code**

An engineer's Claude Code session, a Cowork session and a standalone chat can all happen with no claude.ai project around them. To have that activity counted under a label like a cost code, next to the projects in the same report, a Claude Enterprise organization uses chat and session tags with the Usage and Cost Analytics API. Only eligible organizations have these reports, which are in beta behind the header `analytics-usage-cost-2026-08-24`.